**Capacity errors on a Claude Tag Bundle**

The Claude Tag API is a beta for Claude Enterprise organizations only, and requests carry the header `anthropic-beta: experimental-claude-tag-2026-10-21`. A Bundle in this API holds, among other things, credentials and domain entries. A domain entry allows or blocks requests to hosts, and error messages refer to these entries as "Bundle Domains". Each of the two collections has a limit, and each limit has its own error code in `error.details.error_code`.

When the credentials are full, the API answers with status `400` and the code `credential_limit_exceeded`:

```text
the bundle holds as many credentials as it can
```

Two remedies exist. You can delete one of the Bundle's credentials and then add yours, or you can put the new credential in a different Bundle.

A full set of domain entries produces `domain_limit_exceeded`, also with status `400`:

```text
the bundle holds as many Bundle Domains as it can
```

Deleting an entry first works here too. The second remedy differs from the credential case: instead of creating another entry, you can add the host to an entry that already exists. That only fits when the existing entry has the action, ports, methods, and paths that you want for the new host.

The `400` on `domain_limit_exceeded` follows the general pattern for domain errors, the family of errors returned when a request changes a Bundle's domain entries. All of them use `400` apart from `domain_already_exists`, which uses `409`. Because several codes share one status, a client that sees `400` should read the error code before it concludes that a Bundle is full.